The shape of a request can stop the Claude API from handing a refusal to a backup model. If the request continues a message thread, a fallback model might be skipped, and sending the whole conversation with no thread makes that model reachable. If the request has a schema, through structured outputs or strict tool use, certain cases receive no fallback at all. Both limits belong to server-side fallback, the beta enabled by `server-side-fallback-2026-07-01`.